**Reference: where the litigation-legal plugin keeps matter data**

Anthropic's litigation-legal plugin stores all matter data under one directory:

```
~/.claude/plugins/config/claude-for-legal/litigation-legal/
```

Two things sit at the top of it. `CLAUDE.md` is the practice-level profile. `matters/` holds one `<slug>/` folder for each matter, along with an `_archived/` folder for closed matters, which are readable but not active.

**Naming.** A slug is the short name that identifies a matter and names its folder. The `matter-workspace` skill requires slugs to be lowercase with hyphens and gives `acme-msa-2026`, `zenith-renewal` and `vendor-xyz-nda` as examples. When a slug is reused across archived and active matters, the archived one is preserved under `_archived/<slug>/`.

**Contents of a matter folder.**

| Item | What it holds |
|---|---|
| `matter.md` | client, counterparty, matter type, key facts, overrides |
| `history.md` | dated log of events, decisions, drafts, reviews |
| `notes.md` | free-form working notes |
| `outputs/` | skill outputs for this matter (optional subfolder) |

The notes for `zenith-renewal`, for instance, are at `matters/zenith-renewal/notes.md` while the matter is open.

**The active matter.** No separate state file records which matter is in use. That information lives in the practice-level CLAUDE.md, on the `Active matter:` line under the heading `## Matter workspaces`. The skill names this line as the single source of truth, and switching to another matter consists of editing it.